# How to inspect an Agent Skill's files before enterprise deployment

Use this procedure for any Agent Skill, a directory of instructions for Claude built around `SKILL.md`. It covers part of the enterprise review checklist, and it applies equally to a Skill from an outside party and one written by a colleague.

1. **Read everything in the directory.** Start with `SKILL.md`, continue through each markdown file it references, and finish with the bundled scripts and resources.

2. **Run the scripts in a sandbox.** Files matching `*.py`, `*.sh` or `*.js` are rated High concern, since they execute with full access to the environment. Confirm that what they produce lines up with the Skill's description.

3. **Search for network access.** Look through both scripts and instructions for `http`, `requests.get`, `urllib`, `curl` and `fetch`. URLs, API endpoints and network calls are rated High as a possible route for data exfiltration, meaning data being moved outside the organization. Check that each external URL points to a domain you expect.

4. **Search for secrets.** An API key, token or password written into a Skill file is a High finding, because it is exposed in Git history and in the context window. Have the author move it to an environment variable or a secure credential store.

5. **Inventory tools and commands.** Write down every bash command, file operation and tool reference the Skill tells Claude to use. Tool calls are rated Medium, but weigh the combined risk when file-read tools and network tools appear in the same Skill.

Adversarial instructions and data exfiltration patterns are also on the checklist and need their own pass.